**I end every Claude Code prompt with "keep going, loop until done, don't be lazy." A colleague says that's pointless. Who's right?**

Your colleague, mostly. Current Claude models usually continue through an agreed task without being told, so those lines can go.

Giving Claude a check to pass, such as a failing test that has to turn green, is a different matter and is still worth doing.

"Usually" means a run can still stop short. If you are at the keyboard, say `continue`. For runs that nobody is watching, `/goal` or a `Stop` hook can send Claude back to work.